A CAD administrator hears that a new flange will be estimated by starting from a similar part the plant modeled earlier. Her worry is that the older file will be altered along the way.

The claude-for-manufacturing plugin's geometry estimate handles this as geometry path `B`: a drawing plus a different prior part whose model on file is named as the starting point. The prior model is opened, the drawing's changes are applied, and the result is saved as a new document. The prior model is never overwritten. The `origin` field is `adapted_from_prior`.

Two conditions limit the path. It needs a different part, so a new revision of the same part is C2, the path that generates the model from the drawing. Where the prior model is unavailable, the line falls back to C2 and the estimate says so.